**Reviewing a teammate's Claude Code analytics exporter, I see a custom User-Agent. Why bother with that?**

Your teammate is following Anthropic's recommendation. Integrations built on the Claude Code Analytics API should set a User-Agent header, because it helps Anthropic understand usage patterns. The suggested form has an app name, a version and a URL:

```text
User-Agent: YourApp/1.0.0 (https://example.com)
```

Sent with a request, it looks like this:

```bash
curl "https://api.anthropic.com/v1/organizations/usage_report/claude_code?starting_at=2025-09-08" \
  -H "anthropic-version: 2026-10-21" \
  -H "x-api-key: $ANTHROPIC_ADMIN_KEY" \
  -H "User-Agent: YourApp/1.0.0 (https://example.com)"
```

Swap in the exporter's own name, version and URL. The User-Agent is sent in addition to the Admin API credentials that this API requires.